**The Message Batches API: Asynchronous Processing on the Claude Platform**

Anthropic introduced the Message Batches API on the Claude Platform on October 8, 2024. It handles large volumes of queries asynchronously, meaning that a developer submits work and collects the results later instead of waiting for each answer as it is requested. The API was designed for tasks that are not time-sensitive, and it runs them at lower cost.

A batch is a group of queries sent together. According to the October 2024 announcement, one batch could hold up to 10,000 queries, and Anthropic processed each batch within 24 hours, often much quicker. In return for accepting that wait, the developer pays 50% less than for standard API calls. The discount covers input tokens and output tokens alike, and Anthropic presents it as a way for developers to take advantage of infrastructure cost savings.

The intended users are developers who send Claude vast amounts of data and do not need real-time responses. Anthropic names analyzing customer feedback and translating languages as typical cases. Without batching, such a developer might have to manage a complex queuing system or worry about rate limits, which cap how many requests can be made. With the Message Batches API, the developer submits the group of queries and Anthropic handles the processing.

Anthropic also lists enhanced throughput as a benefit. Batch users get higher rate limits, so they can process much larger request volumes, and that traffic does not impact their standard API rate limits.